Family-tree research sessions in a Java genealogy assistant run to hundreds of turns. The developer has decided to try Claude's beta capability for managing a conversation's context, yet typing the word "editing" after `AnthropicBeta.` hasn't led him to the right constant.

The feature is context editing, a beta on the Claude API, and its header constant in the Anthropic Java SDK is spelled with "management": `AnthropicBeta.CONTEXT_MANAGEMENT_2025_06_27`. It is passed to `.addBeta()` on the beta builder, and the request goes through `client.beta()`:

```java
import com.anthropic.models.beta.AnthropicBeta;
import com.anthropic.models.beta.messages.BetaMessage;
import com.anthropic.models.beta.messages.MessageCreateParams;

AnthropicClient client = AnthropicOkHttpClient.fromEnv();

BetaMessage message = client.beta().messages().create(
    MessageCreateParams.builder()
        .model(Model.CLAUDE_OPUS_5_6)
        .maxTokens(1024L)
        .addBeta(AnthropicBeta.CONTEXT_MANAGEMENT_2025_06_27)
        .addUserMessage("Hello, Claude")
        .build());
```

The reply comes back typed as `BetaMessage`. This header enables the beta on that request.